At a large engineering consultancy, a systems analyst pulls the company's Anthropic member roster and receives exactly 500 people, although she knows the headcount is higher. She suspects that records have gone missing.

The number comes from a default in the Claude Compliance API. Its List organization users endpoint, `GET /v1/compliance/organizations/{org_uuid}/users`, accepts an optional `limit` query parameter that caps how many results one response holds. Left out, it defaults to 500. It can be set as low as 1 and as high as 1000. To fetch the largest allowed batch she sends:

```bash
curl "https://api.anthropic.com/v1/compliance/organizations/$ORG_UUID/users?limit=1000" \
    -H 'anthropic-version: 2026-10-21' \
    -H "Authorization: Bearer $ANTHROPIC_COMPLIANCE_API_KEY"
```

An organization with more than 1000 members still needs several requests. When the response's `has_more` field is true, she passes its `next_page` token as the `page` parameter.